An open-source maintainer copies bug reports and diffs out of GitHub by hand, pastes them into his prompts, and then pastes Claude's replies back as comments. He would like to skip that work without handing a token to a remote machine.

Claude Code cloud sessions have built-in GitHub tools for this. With no setup, Claude can read issues, list pull requests, fetch diffs, and post comments. He can write something like "read issue 42, look at the diff of the related pull request, and comment with your findings."

The tools authenticate through the GitHub proxy, which uses whichever GitHub authentication method he configured. As a result, his token never enters the session's container.

Cloud sessions are available on Pro, Max, Ultra, and Team plans, and for Enterprise users with a seat that includes Claude Code.